`POST /v1/organizations/plugins/{plugin_id}/installation_settings/organization` gives an organization-owned plugin its own organization-wide setting in the Claude Enterprise Plugins API. From that point the plugin stops inheriting the default installation setting of its marketplace, and this happens even when the value sent equals the default. The plugin's `organization_installation_preference_inherited` becomes `false`, and later edits to the marketplace default pass it by. Removing the organization-wide setting restores inheritance and leaves the settings of groups as they were.